The headline score of an eval for a Claude API application is the number you report as the result of a run. Produce it yourself: read the raw result rows, take the `grade` value recorded for each test case, and do the aggregation by hand or in your own script before reporting anything. An aggregate field in the results should not be trusted alone, because mixups between a mean and a sum, or between per-rep and per-case figures, can make a change look like a breakthrough when it is not.